The app that displays every Slides deck is an example of a file shared through an Artifact type, and a Compliance API ZIP of an Artifact version's files may not contain it. Shared files can be dropped if the type belongs to an organization other than the Artifact's (Anthropic owns its built-in types) or has access rules unrecognized by the API. Other files that the version points to in a different Artifact can be dropped as well. Each dropped file is recorded with `original_path`, `sha256`, `size_bytes` and `mime_type` under `omitted_files` in the `files.json` index.